**Role-by-role reference: which Developer API keys can you create in the Claude Console?**

Developer API keys are the secrets used to call Claude. A personal key acts as you, a service account key acts as a service account, and a legacy workspace key acts as no one. Find your role below. An organization admin can also turn key creation off.

**Organization admin.** Every kind is available to you. Admins hold the Workspace Admin role in all workspaces, which covers workspace-scoped personal keys and legacy workspace keys anywhere. Admins can make organization-scoped personal keys too, and they are the only role that can create service account keys.

**Organization developer.** You can create a personal key scoped to the organization, and a personal key scoped to any workspace you're a member of. Service account keys are not available to you.

**Workspace Developer, Workspace Limited Developer, or Workspace Admin.** Within the workspace where you hold that role, you can create a personal key scoped to that workspace or a legacy workspace key.

**Organization user.** Your ability comes from a workspace role, so use a workspace where you are a Workspace Developer, Workspace Limited Developer, or Workspace Admin:
1. Open the API keys page and click **Create key**.
2. If the dialog starts by offering other ways to connect, click **Somewhere else**.
3. Set **Scope** to that workspace.

**Special case: the default workspace.** It keeps no member list, so organization developers and organization admins can create both personal keys and workspace keys in it.